Developers at a game studio work with more than one model in Claude Code, and the studio's platform engineer wants to limit how high they can turn up the effort. His question is where the limit goes: once for the whole configuration, or separately for each model.

Claude Code supports both placements. The setting is `maxEffortLevel`, a cap on the effort level that Anthropic's changelog describes as a way for admins to keep spend predictable. It can be written at the top level of the settings, or it can be written per model under `modelSettings`. If the engineer wants a cap that isn't attached to a particular model, he uses the top level. If he wants to decide the cap model by model, he sets `maxEffortLevel` for each one under `modelSettings`.